A meal-planning startup wants people to log in with the Claude account they already have, and the lead developer needs to know how much the launch can depend on it. On Claude Platform, this is signing in with Claude, and it is a Beta Service. That means prerelease software, provided under the company's agreement with Anthropic, such as the Commercial Terms of Service, and under the Service Specific Terms.

Two consequences matter for the launch plan. Endpoints, parameters, and behavior can change during the beta, so the team should be ready to revise the sign-in code it writes now. The feature also might not be suitable for production use, which the team has to weigh before relying on it for paying customers.